Every morning Jonas starts a Claude Code cloud session, and before Claude begins working he wants a data file fetched from his team's authenticated API. He put the download command in the environment's setup script, the script that runs before Claude starts. The API key is already saved on the environment as a network secret, and he wants the script's request to carry it without writing the key into the script.

Setup scripts have a specific way to do this: put `with-network-secrets` before the command.

```bash
with-network-secrets curl https://api.example.com
```

Anthropic's agent proxy attaches a network secret when the request's host matches one listed on that secret, so `api.example.com` has to be among its hosts. Network secrets exist only in Anthropic-hosted cloud environments, on Pro, Max, Ultra, Team, and Enterprise plans. A self-hosted environment doesn't have them.